`platformOverrides` is part of `sessionStatusLine`, the Claude Desktop setting for third-party (3P) deployments that shows a line printed by a program above the message box. Added in v4.16336.0 (2026-11-03), it runs a different status line program on Windows, macOS or Linux. An older version that finds `platformOverrides` rejects the whole setting and shows no status line, so add it only after all devices are updated.